`get_by_category` is the tool in Claude's ICD-10 connector for navigating ICD-10-CM diagnosis codes. It works at two levels. A single letter selects a chapter, such as "E" for Endocrine diseases, and a 3-character value selects a category, such as "E11" for Type 2 Diabetes.